Most commands typed while Claude is working in Claude Code wait in the queue until the turn ends, but some skip the queue and execute as soon as they're sent. Three of these adjust a setting: the model, the effort level, or fast mode. They differ in timing. A model change applies from the next request in the running turn, after any cache warning is confirmed. An effort change starts with the next message you send. A speed change lands by your next turn. The commands are `/model`, `/effort`, and `/fast`, respectively.